**How to Clean Up an Agent's Code Dependencies**

These steps follow the supply chain phase of Anthropic's "Zero Trust for AI Agents" guide. Its starting observation is that most software supply chains are mostly open source and that most open-source projects come with no service-level agreement.

1. **Score every dependency automatically.** Run OpenSSF Scorecard in CI. It rates each dependency on signals like branch protection, fuzzing coverage, signed releases and maintainer activity, and it helps identify unmaintained packages. Wire it in alongside your AI Bill of Material (AI-BOM), the record of your AI components, so that model components and code dependencies carry the same risk signals.

2. **Look for duplicates.** Most large codebases, the guide says, collect multiple libraries doing the same job, such as several HTTP clients or several JSON parsers. Each one adds attack surface with no functional gain. Point a frontier model at your lockfile and ask which dependencies overlap and what migration would look like. The guide describes this as typically a one-hour exercise that surfaces consolidation worth doing.

3. **Fix what can be reached.** Evaluate the reachability of vulnerable code so that you remediate the smallest set that actually matters. Pair this with continuous delivery pipelines that run regression tests on updates, which lets you deploy patches quickly with confidence that nothing broke.

4. **Replace small, abandoned packages.** When a dependency is small, scores poorly on Scorecard and is not actively maintained, have a frontier model reimplement the subset of functionality you actually use. The guide calls this AI vendoring, says it is often safer than continuing to depend on the package, and tells teams to treat it as "a standard response to an unhealthy dependency, not an exotic workaround."